Questions about swipes, swipe-up rate, video views or purchases on Snapchat Ads go to the snapchat-ads skill. Pinterest Ads questions about checkouts, conversions, reach, frequency or CPM (cost per thousand impressions) go to pinterest-ads. Leads and conversions on LinkedIn Ads, along with spend, impressions, clicks, click-through rate (CTR) and cost per click (CPC), are handled by linkedin-ads. These metrics are examples of what each skill covers, and all three skills belong to Windsor.ai for Social Ads, a Claude marketplace plugin.